`CLAUDE_CODE_PROXY_RESOLVES_HOSTS` can no longer be set from settings files where the host manages the network, as of Claude Code 2.1.319; it has to be set in the process environment. The same release changed the automatic certificate repair behind a TLS-inspecting proxy, which no longer runs when `ALL_PROXY` is the only proxy variable set. The fix is to set `HTTPS_PROXY` to the proxy's http:// URL instead.